**`s3_mount_error`**

`s3_mount_error` (`BetaManagedAgentsS3MountErrorObject`) is the general mount failure that a `session.error` event can report in beta Managed Agents sessions on Amazon Bedrock. It is used when a mount failed and no more specific error type describes why. The same type can also be sent when the sandbox is not ready in time, and in that case `path` is null. No tool runs in the sandbox until it starts successfully.